A backend engineer has an agent that writes decent text, but his users want Word files. His workaround so far is to emit plain text and ask people to paste it into a blank document. He is looking for an example that shows which tool an agent can use to create the Word file itself.

The Resume Generator demo for the Claude Agent SDK is such an example. It sits in the anthropics/claude-agent-sdk-demos repository and uses the `docx` library for Word document generation. After researching a person through web search, the demo generates a JavaScript file that creates the resume with `docx`, then executes that script to produce a `.docx` file. He can watch this happen by running `npm install` followed by `npm start "Person Name"`, then opening `agent/custom_scripts/resume.docx`.